**Can I skip all the `anthropic-*` headers on Get Tunnel Certificate, since they're optional?**

*They're all marked optional, so I planned to send only my authorization.*

Don't drop the beta header. The Get Tunnel Certificate endpoint of the Claude Tunnels API (`GET /v1/tunnels/{tunnel_id}/certificates/{certificate_id}`) accepts three headers that are listed as optional:

- `anthropic-version`, a string
- `anthropic-beta`, an array of AnthropicBeta values
- `anthropic-workspace-id`, a string

Despite that label, the Tunnels API as a whole requires `anthropic-beta: mcp-tunnels-2026-06-22`, so send that value with your request. The API is a research preview, which also means it may change without a deprecation period.